`SYSTEM_PROMPT` and `DEFAULT_TASK` are two settings in the `config.py` of a breakout in Anthropic's Python Agent SDK workshop (`anthropics/agent-sdk-workshop`). `SYSTEM_PROMPT` holds the main agent's instructions, and most iteration on a breakout agent happens there. `DEFAULT_TASK` is what is shown when you press Enter at the prompt. Neither setting has one fixed default, as the default of each varies.